**Omitting `includeContext` or using `"none"` in MCP Sampling**

A Model Context Protocol (MCP) implementation that still uses Sampling has two ways to avoid deprecated values in the `includeContext` field: leave the field out, or give it the value `"none"`. Either choice replaces `"thisServer"` and `"allServers"`, which were deprecated in specification revision 2025-11-25. These two values have no removal schedule of their own. They become eligible for removal along with Sampling, which SEP-2577 deprecated.